Making a copy of a provided template workbook was the fast way to begin with Claude for Sheets as of July 2, 2024. The advice appears as a reference answer among the evaluation questions in the Claude Cookbook's guide to retrieval augmented generation (RAG). The workbook to copy is the Claude for Sheets template workbook, and copying it was the core information that a correct answer needed to convey.